Reading Claude tracing data means telling the whole apart from its pieces. The complete record of one request's passage through a system is what OpenTelemetry calls a trace. Each single step inside that record, for instance a tool use or a request to the model, is called a span. These two terms apply equally to tracing from the Claude API and tracing from the Anthropic SDK.